**Questions and answers: looking up a Workspace member through the Claude API**

*I want to see one person's membership in one Workspace. Which endpoint does that?*

Get Workspace Member does. It belongs to the organization part of the Claude API, and it returns the membership record of a single user in the specific Workspace that you name.

*How does the API key travel with the request?*

Anthropic's example request for Get Workspace Member sends the key as a bearer token in the `Authorization` header. In curl, with the key stored in the shell variable `ANTHROPIC_API_KEY`, the option is written as follows:

```bash
-H "Authorization: Bearer $ANTHROPIC_API_KEY"
```

*My script reads the `type` field to find the role, and it prints `workspace_member` for someone I expected to be an admin. What went wrong?*

The script is reading the wrong field. In the example response for Get Workspace Member, `type` is `"workspace_member"`, which labels the object as a Workspace membership record. That same response has a separate field for the role:

```json
{
  "type": "workspace_member",
  "user_id": "user_01WxYzAbCdEfGhJkMnPqRsTu",
  "workspace_id": "wrkspc_01AbCdEfGhJkLmNpQrStUvWx",
  "workspace_role": "workspace_admin"
}
```

*Which field should a role check use, then?*

It should use `workspace_role`. The user in the JSON above has `"workspace_admin"` there, even though `type` reads `"workspace_member"`. Both values start with `workspace_`, which makes them easy to confuse, so point the script at `workspace_role` whenever the question is what role a user holds in the Workspace.